A developer building a recipe-planning app logs every failed Claude API call as "request failed" and can't tell a bad key from a busy server. The Claude API pairs HTTP status codes with named error types, so logging both makes failures sortable:

| Status | Error type |
| --- | --- |
| 400 | `invalid_request_error` |
| 401 | `authentication_error` |
| 402 | `billing_error` |
| 403 | `permission_error` |
| 404 | `not_found_error` |
| 409 | `conflict_error` |
| 413 | `request_too_large` |
| 429 | `rate_limit_error` |
| 500 | `api_error` |
| 504 | `timeout_error` |
| 529 | `overloaded_error` |

The type arrives in the JSON response body, in the `type` field of the top-level `error` object, next to a `message`. The pairing isn't strictly one to one. `invalid_request_error` might also appear with unlisted 4XX codes, and `timeout_error` also comes with other statuses, such as a 500.